Update Bundle Repositories, the beta Claude API endpoint that replaces the GitHub repositories a Claude Tag Bundle grants Claude access to, has error codes beyond its repository-specific ones such as `repository_not_available`. Four of them use HTTP status 400: `bundle_attachment_not_supported`, `bundle_on_call`, `cmek_not_ruled_out` and `cmek_operation_unsupported`. One uses HTTP status 409: `slack_channel_set_up_settings_conflict`. Each code is the value of `error.details.error_code` in the response body.